**Q: Our Access Transparency feed is completely empty. So nothing at Anthropic has touched our Claude API prompts, right?**

That reading goes too far. An empty feed means that no human at Anthropic has viewed your organization's covered content. It does not mean automated systems left the content unprocessed.

Access Transparency writes an `anthropic_access` activity to your Compliance API Activity Feed for each human view by Anthropic personnel. Automated safety systems and classifiers go on processing your content during normal operation, and that work generates no `anthropic_access` events. The accurate way to describe an empty feed is "no human views of covered content," and events can take up to 2 business days to arrive, so the most recent period might still fill in.